`sandbox_egress_restricted`, `external_key_changed`, `authorization_check_unavailable` and `workspace_created_incomplete` are the four error codes of the Claude API's beta Create Workspace endpoint (`POST /v1/organizations/workspaces`) that don't use HTTP 400. The first comes with status 403, the second with 409, and the last two with 503. Every other code listed for the endpoint uses 400. Each is the value of `error.details.error_code` in the response body.